`BashCodeExecutionToolResultBlock` and `CodeExecutionToolResultBlock` are the two result block types that Go code handles when reading a Claude code execution response. The Anthropic Go SDK separates them with a type switch over `response.Content`. A third case, `ServerToolUseBlock`, shows the server tool call itself through its name and raw JSON input. On either result block, `b.Content` is a union, so its `Type` is checked first.

```go
for _, block := range response.Content {
    switch b := block.AsAny().(type) {
    case anthropic.ServerToolUseBlock:
        fmt.Println("tool:", b.Name, "input:", b.JSON.Input.Raw())
    case anthropic.BashCodeExecutionToolResultBlock:
        fmt.Println("bash result:", b.Content.Type)
    case anthropic.CodeExecutionToolResultBlock:
        fmt.Println("result:", b.Content.Type)
    }
}
```